Forty columns is the narrowest prose width Claude Code will honor for Claude's responses. A smaller number such as `30` is ignored, and so is a fractional one such as `80.5`, because only whole numbers from `40` up count. With no width configured, which is the default state, text simply wraps where the terminal ends. To wrap at 80 columns in v2.1.282 or later, write `{"maxProseWidth": 80}` in a settings file; `maxProseWidth` is the key that holds this limit.